**Our largest account keeps asking for zero data retention on Claude. What makes a company like that qualify when they buy through our platform?**

The account can qualify in one of two ways. Either it appears on Anthropic's eligibility list, or it meets eligibility criteria that Anthropic approved for your platform in writing. Whichever applies, the company also needs a direct agreement with you, since neither route counts without one. Anthropic calls such companies your "end customers," and this check for zero data retention (ZDR) applies to certain models. If your account satisfies neither route, or lacks the direct agreement, don't start serving it with ZDR. On the models the check covers, it gets standard data retention.